# How to run your own alert scripts from Claude Code notifications

The `Notification` hook event runs whenever Claude Code sends a notification, and its matcher is the notification type.

**1. Add one matcher per type.**

```json
{
  "hooks": {
    "Notification": [
      {
        "matcher": "permission_prompt",
        "hooks": [{ "type": "command", "command": "/path/to/permission-alert.sh" }]
      },
      {
        "matcher": "idle_prompt",
        "hooks": [{ "type": "command", "command": "/path/to/idle-notification.sh" }]
      },
      {
        "matcher": "plugin_notification",
        "hooks": [{ "type": "command", "command": "/path/to/mod-alert.sh" }]
      }
    ]
  }
}
```

Leaving out `matcher` runs the handler for every type.

**2. Know when each script starts.**

* `permission_prompt` means Claude is waiting for approval of a tool use or of a sandboxed command's network request (in terminal sessions, the network case needs v2.1.246 or later). In a terminal it fires after about six seconds without typing, counted from the prompt's appearance and deferred by each keystroke. `PermissionRequest` is the event to use when a tool permission request must trigger a hook at once.
* `idle_prompt` fires in a terminal or background session roughly 60 seconds after Claude finishes responding. You must not have typed since, and no background agent, such as a background subagent, may still be running. It is withheld while Claude Code waits for a claude.ai usage limit to reset. When that wait ends on its own, a `quota_auto_resume_*` type fires instead.
* `plugin_notification` fires when a mod, a plugin that registers JavaScript function hooks, calls `$.ui.notify`. The `title` your script receives is the mod's name unless the mod supplied one.

**3. Turn off desktop alerts if your scripts replace them.** The `preferredNotifChannel` setting, even at `notifications_disabled`, changes only how you are alerted. Your hooks keep running.